Putting a label such as "Live" on top of video in the Zoom Video SDK for Web means changing the frames themselves. In the example from the Zoom plugin's video-sdk/web skill, kept in `video-processor-worker.js`, a `processFrame(input, output)` method gets a drawing context from `output.getContext('2d')`, paints the incoming frame with `drawImage`, adds the text and ends by returning `true`. That method belongs to a subclass of `VideoProcessor`, the SDK class for intercepting and modifying video frames.

```javascript
class MyVideoProcessor extends VideoProcessor {
  processFrame(input, output) {
    const ctx = output.getContext('2d');
    ctx.drawImage(input, 0, 0);
    ctx.fillText('Live', 20, 40);
    return true;
  }
}
```